The Code Review skill from Anthropic sets up automated reviews of pull requests (PRs) in a team's CI/CD workflow. According to Anthropic's cybersecurity solutions page, these reviews are meant to catch logic errors, security vulnerabilities and regressions across the full codebase. Anthropic presents the skill under the heading "Ship secure code in your CI/CD workflow."